Notion is "the translation layer to agents," in the words of its product manager Eric Liu. Anthropic had asked him, in a Q&A on Claude Managed Agents after the launch of Notion's External Agents feature, how he thought Notion would change over the next six months. Liu answered that the interface is becoming more about human beings reviewing the work of agents.